Deleting a workspace-attached user profile on Claude Platform uses the Admin API, which needs admin access, and takes four steps:

1. List your workspaces, read every page, and match the profile's ID in `user_profile_id`. On Claude Platform on AWS, list them in each AWS account and region that you use.
2. Take out what you still need, and delete what you have to erase.
3. Archive each workspace. This can't be undone, stops all requests through it, and is also possible in the Claude Console.
4. Delete the user profile.